**Q: My employer may have rights to the code I write. What would the claude-code-playground contributor agreement expect from me in that case?**

Section 4, Legal Entitlement, of the claude-code-playground Individual Contributor License Agreement (CLA) v2.2 has you represent that you are legally entitled to grant the agreement's license. If your employer has rights to intellectual property you create that includes your contributions, you also represent one of three things: that you have received permission to make contributions on behalf of that employer, that the employer has waived those rights for your contributions to Anthropic, PBC, or that the employer has executed a separate Corporate CLA with Anthropic, PBC.